Rashid administers Windows PCs for an insurance broker. He set company-wide Claude policy for every machine, then added an extra setting for one analyst's account. The extra setting has no effect.

This is how Claude Desktop on third-party (3P) treats the two Windows policy hives, the machine-level and user-level branches of the registry. It knows these locations:

```
Machine policy: HKLM\SOFTWARE\Policies\Claude
User policy:    HKCU\SOFTWARE\Policies\Claude
Local:          %LOCALAPPDATA%\Claude-3p\configLibrary\
```

The hives aren't merged. When machine policy is present under `HKLM\SOFTWARE\Policies\Claude`, the app ignores `HKCU\SOFTWARE\Policies\Claude` entirely, including keys that machine policy never mentions. Rashid's addition sits in the user hive on a PC that has machine policy, so it is never applied. To make it count while machine policy stays in place, he writes the key under `HKLM\SOFTWARE\Policies\Claude` and has the analyst fully quit and reopen the app.